**Worked example: reading a List Invites response from the Claude API**

A `GET` request to `https://api.anthropic.com/v1/organizations/invites` lists the organization's invites. This endpoint is called List Invites, and its documented example response with status 200 looks like this:

```json
{
  "data": [
    {
      "id": "invite_015gWxCN9Hfg2QhZwTK7Mdeu",
      "accepted_at": "2019-12-27T18:11:19.117Z",
      "created_by": {
        "type": "user_actor",
        "user_id": "user_01WxYzAbCdEfGhJkMnPqRsTu"
      },
      "email": "user@example.com",
      "expires_at": "2024-11-20T23:58:27.427722Z",
      "invited_at": "2024-10-30T23:58:27.427722Z",
      "rbac_group_ids": [
        "string"
      ],
      "role": "admin",
      "status": "pending",
      "type": "invite"
    }
  ],
  "first_id": "first_id",
  "has_more": true,
  "last_id": "last_id"
}
```

Start with the single invite in `data`. Its `id` is `invite_015gWxCN9Hfg2QhZwTK7Mdeu` and its `type` is `"invite"`. It shows the `email` value `user@example.com`, the `role` value `admin` and the `status` value `pending`. Three timestamps appear: `invited_at`, `expires_at` and `accepted_at`. The nested `created_by` object has the `type` `"user_actor"` and a `user_id`, and `rbac_group_ids` is an array.

Next, decide what to request. The example shows placeholder text for `first_id` and `last_id`, but these fields hold the first and last IDs in `data`. They serve as cursors, which are object IDs that mark a position in the list.

To move forward, send `last_id` as the `after_id` query parameter. The endpoint answers with the page of results immediately after that object. To move backward, send `first_id` as `before_id`, which yields the page immediately before that object. With `has_more` set to `true`, more results remain in the direction that was requested, so a forward-moving client makes another call with `after_id`.